**Q: How do I give my own Google account permission to call Claude Models on Google Cloud (Anthropic managed) from my laptop?**

Grant yourself the `roles/claude.user` IAM role on the project with the gcloud CLI:

```bash
gcloud projects add-iam-policy-binding my-project-id \
  --member="user:you@example.com" \
  --role="roles/claude.user"
```

Put your project ID in place of `my-project-id` and your Google account's email address in place of `you@example.com`. The command requires permission to change the project's IAM policy. If you aren't sure which project gcloud is currently using, this prints it:

```bash
gcloud config get-value project
```

The role is one prerequisite for local development with Claude Models on Google Cloud (Anthropic managed). You also need Application Default Credentials for the same account and your workspace ID.